The card is what Claude shows in the conversation in place of an MCP App view (a rendered instance of the app's UI) whose `availableDisplayModes` list has `fullscreen` but not `inline`, in a conversation that has the side panel. When a tool call creates such a view and the side panel shows something else, such as a file or another connector's view, the new view waits behind its card. Its declaration, the second argument of the MCP Apps SDK's `App` constructor, looks like this:

```ts
{ availableDisplayModes: ["fullscreen"] }
```